An SRE named Tomás has two observability tools receiving trace data from the same Claude API workspace: a trial tool and the one his team relies on. The trial is over, but he has been putting off cleanup because he fears that removing one connection will silence the workspace's traces everywhere.

His fear doesn't apply. In the Claude API, each tool is set up as a telemetry destination, and the beta organization endpoint `DELETE /v1/organizations/telemetry_destinations/{destination_id}` removes one of them. Once the trial destination is deleted, the API stops sending spans to it. Spans from the workspaces it covered keep flowing to any other destinations that cover those same workspaces, so the main tool continues to receive them. Tomás should pick the right ID, since the deletion can't be undone.